**Capture files: where they live and when they are deleted**

Capture files for a preserved-thinking diagnosis contain Claude API conversations as end users actually had them. Redacting them breaks the measurement, since the check on models such as Opus 5.5 compares the bytes. Four handling rules follow. Store the files outside the repository, or have version control ignore them. Never commit them, nor any eval set derived from them. Run the diagnostic scripts on a machine that may hold that data. Delete the files once the work is done.